After noticing that one analyst uses Cowork all day, a marketing team lead drafts a rota so that nobody drains the shared pool and leaves colleagues short. Her company is on a usage-based Claude Enterprise plan, and on that plan the pool she pictures doesn't exist.

No token allowance is allocated on usage-based Enterprise, so there is nothing to divide. Each team member's usage is metered and billed to the organization at API rates. The analyst's heavy use takes nothing away from what teammates can use, although it does add to the organization's bill.

She can drop the rota. If cost is her real concern, an admin can set spend limits at the organization or user level. Seat-based Enterprise plans with Standard and Premium seats work differently and have usage limits.